**A conversation about where advisor money goes**

"I don't follow the bill," Priya said. "Our executor sends many requests per task and the advisor gets called once or twice. How could the advisor cost more?"

Tomas opened the figures from Anthropic's internal agentic-coding benchmark, 370 repository tasks graded by their own tests. "It did in this run. Claude Opus 5.5 did the work at `high` effort and consulted the released Claude Fable 5.1. The pairing scored 90.1% at $2.92 USD per attempt: $1.55 for consultations, $1.36 for the executor."

"Are both sides priced the same way?"

"Both at list prices, per attempt, as a customer's organization is metered. The caching differs. For every agent-loop request, the prior prompt counts as a cache read and the new tokens as a 5-minute cache write. An advisor call uses no cache, so it's priced from its recorded tokens."

"Then the advice has to make the executor cheaper to earn anything back."

"With Claude Opus 5.5 it barely did. Alone at `high` it cost $1.38, two cents more than with advice."

Priya remembered a different number. "Wasn't there a run where the saving was real?"

"August 24 to 25, 2026, with a Claude Opus 5 executor and a pre-release snapshot of Claude Fable 5.1. That executor consulted about twice per attempt and spent $1.26 less than Claude Opus 5 alone at its default. The consultations cost $2.47, so the saving covered about half. The total was $6.21 per attempt, and at the time it was the most accurate configuration measured."

"So I can't carry the August saving into our estimate."

"Not for Claude Opus 5.5. Use the $1.36 and $1.38 figures."